**Q: I assumed everyone who installs the regulatory-legal plugin gets per-client matter workspaces from the start. Is that so?**

No. In the regulatory-legal plugin of Anthropic's claude-for-legal repository, matter workspaces, which keep each client's or engagement's context separate, are off by default. In-house users run at practice level only and do not see them. There are two ways to turn them on. They are enabled at cold-start, the plugin's first-run interview (`/regulatory-legal:cold-start-interview`), for users in private practice. They can also be enabled by editing the `## Matter workspaces` section of the practice-level CLAUDE.md, the file that holds the practice profile.